**Q: `cai_touch` and `__ssid` showed up after I used claude.ai. Third-party trackers?**

Neither is third party. Both are first-party security cookies from Anthropic, and both belong to the necessary category, which provides the basic functionality of Anthropic's Services and cannot be refused. Anthropic lists four first-party cookies with the purpose "Security":

- `__ssid` lasts 13 months and applies to anthropic.com and claude.ai.
- `anthropic-device-id` lasts 10 months and applies to claude.ai and console.anthropic.com.
- `anthropic-consent-preferences` lasts 1 year and applies to anthropic.com and claude.ai.
- `cai_touch` lasts 1 year and applies to claude.ai.

Of these, `__ssid` has the longest lifespan and `anthropic-device-id` the shortest.